**Sending a product manual PDF to Claude with an instruction (C#)**

Two content blocks make up a user message that asks Claude to work on a PDF: a document block with the base64-encoded file and a text block saying what to do. With the Claude API C# SDK, the caller does not write a media type or a source type for the file. The values `"application/pdf"` and `"base64"` are applied to `MediaType` and `Type` by the class that takes the encoded data, `Base64PdfSource`.

```csharp
var message = new UserMessageParam {
    Content = new List<ContentBlockParam> {
        new DocumentBlockParam { Source = new Base64PdfSource { Data = manualBase64 } },
        new TextBlockParam { Text = "List the setup steps in this manual" },
    },
};
```

`manualBase64` is the PDF as a base64 string.